**My impression is that Perspective AI only handles cancellation interviews. Does it do anything before launch or on the lead side?**

It covers more than cancellations. The Perspective AI listing in the Claude marketplace names concept and pricing tests before launch as a typical use. On the lead side, it names conversational intake that qualifies leads instead of collecting form fields. Another typical use is following up with NPS (Net Promoter Score) detractors and passives, so that the conversation explains the score they gave. These sit alongside exit interviews in the listing's examples of what teams do with its AI-moderated conversations.